**Troubleshooting: the Claude API will not disable my federation rule for a workspace**

*Symptom.* A call to `DELETE /v1/organizations/federation_rules/{federation_rule_id}/workspaces/{workspace_id}`, the Claude API endpoint named Remove Federation Rule Workspace, does not return 200. The endpoint's job is to disable a workload identity federation rule for one workspace. Work through the checks below.

*Check the kind of credential.* Admin API keys are not accepted on this endpoint. It requires an OAuth access token, and that token must carry the `org:admin` scope. There are two ways to get one: run `ant auth login --scope org:admin`, or use a workload identity federation rule.

*Check the scope of the rule being changed.* Two scopes are involved, and they are easy to confuse. `org:admin` is the scope of your token, while `oauth_scope` is a property of the rule you want to disable. An OAuth token can manage rules whose `oauth_scope` is `workspace:developer` or `workspace:inference`. Rules with other scopes may need a Console session.

*Check the error code in the body.* Look at `error.details.error_code` in the response. This endpoint can return `sandbox_egress_restricted` there, with HTTP status 403. Like any other Claude API method, it can also return the general HTTP errors, so a failure will not always carry that code.

*Rule out a false lead.* An earlier removal is not the cause of a failure. The endpoint is idempotent, which means that the request succeeds even if the rule had already been disabled for that workspace.